Six Claude calls run each night in a C# job that drafts homework feedback for a school's teachers, yet only five of them show up in the traces. The missing one is always the first: a call made in `Main` a few lines above the tracing setup.

Order is the cause. With the Anthropic C# SDK, the OpenTelemetry tracer provider (the object that collects and exports spans) has to be registered before the first call that should be traced. Moving the setup to the top of the program fixes the gap:

```csharp
using var tracerProvider = Sdk.CreateTracerProviderBuilder()
    .AddSource("com.anthropic.sdk.csharp*")
    .AddConsoleExporter()
    .Build();

AnthropicClient client = new();
```

The client itself needs no extra wiring. Once a provider that adds `com.anthropic.sdk.csharp*` exists, a plain `AnthropicClient client = new();` is enough for the SDK's spans to reach it.